**Half built, or not built at all?**

Two failures during Terraform setup of a customer-owned bucket for Enterprise Frontier Safeguards (EFS, in beta) call for opposite responses. If nothing was created because the bucket name you entered already exists in another AWS account, retrying changes nothing and you need a different name. If the first attempt stopped partway and left some resources missing, the fix that fills them in is running the same Terraform apply again.